Reading an organization's Claude rate limits from an Anthropic SDK starts at an accessor whose spelling depends on the language. Java code calls `client.organization().rateLimits()`, Rust calls `client.organization().rate_limits()`, and PHP uses `$client->organization->rateLimits`. Go and C# share `client.Organization.RateLimits`, while TypeScript uses `client.organization.rateLimits`. Python reaches the same Rate Limits API through `client.organization.rate_limits`, and it offers `client.organization.workspaces.rate_limits` for limits at the workspace level.